A Zoom meeting bot should stop rather than repeat its join attempt in two cases, according to the Zoom plugin's Meeting SDK Bot (Linux) guide. If the "on behalf of" (OBF) token that the bot uses to join for a user has expired or is invalid, the fix is a fresh token, and the error code is `MEETING_FAIL_INVALID_TOKEN`. If the bot was given the wrong meeting ID, the fault lies in its configuration, and the code is `MEETING_FAIL_INCORRECT_MEETING_NUMBER`.